**Q: I assumed the international-expansion skill in claude-for-legal ships with a country-by-country table of notice periods and severance rules that it can quote to me. Doesn't it?**

It doesn't. The international-expansion skill in the employment-legal plugin of Anthropic's claude-for-legal repository says it does not advise on specific local employment law, calling that "outside counsel's job", and does not state country-specific rules from its own knowledge.

Every country is routed through an outside-counsel briefing instead of a stored reference table. The skill drafts that briefing request, which asks counsel about topics such as termination notice and severance, mandatory benefits and employee representation. Every substantive local-law answer comes from the briefing. The skill explains that these rules change frequently and vary by role, headcount and industry.